**Two values of a Google Cloud key that never change**

Someone who set up a Google Cloud key as a CMEK external key config in the Claude API cannot later switch its provider or point it at a different `key_name` through an update, even if no workspace has attached to the config yet. For these two values, there is no editable period at all. The endpoint that carries this restriction is Update External Key, which still allows the config's display name to be edited.